For months, the organizer of an amateur football league has written match reports by hand from score sheets. He knows some Python and wants a program that sends each sheet to Claude, starting from an empty folder.

Two things come before any code. The first is a Claude Console account, created at https://platform.claude.com/. The second is a credential: either a sign-in with the `ant` CLI (`ant auth login`, recommended for local development) or an API key set in `ANTHROPIC_API_KEY`.

The Anthropic Python SDK is the package named `anthropic`. These commands create a project folder, make and activate a virtual environment, and install the SDK into it:

```bash
mkdir claude-quickstart && cd claude-quickstart
python3 -m venv .venv && source .venv/bin/activate
pip install anthropic
```

His program can then `import anthropic`, create a client with `anthropic.Anthropic()` and call `client.messages.create` with the model `claude-opus-5-6`.